A team building a research assistant for market analysts expected the server to screen tool calls from the start. In their API tests, built-in tools ran with no check and MCP tools asked every time.

Those are the API defaults in Claude Managed Agents (beta): no toolset uses `auto`, the policy under which the server decides to allow, deny or ask. You enable it by setting `permission_policy` to `{"type": "auto"}`. Placed in a toolset's `default_config`, it covers the whole toolset. Placed in a `configs` entry, it covers one tool. A Python entry for the whole agent toolset:

```python
{
    "type": "agent_toolset_20260401",
    "default_config": {
        "permission_policy": {"type": "auto"},
    },
}
```

An `mcp_toolset` entry accepts it too, and a custom tool takes it in its own definition. Amazon Bedrock differs: an agent or MCP toolset sent without a policy gets `auto`, or `always_ask` where `auto` isn't available.